"Production setting, CI replay, alert" is the part of a Claude API preserved-thinking migration report that says what was set where for each of those three items. On models such as Claude Fable 5.2, the setting is `"error"` or `"drop_block"`, and never `"error"` in production while an unfixed cause remains. The CI replay runs one multi-turn capture per traffic class with `"error"`. The alert fires on the first `prefix_binding_mismatch` entry per conversation. The report then ends on what is still needed: a measurement budget, an eval prerequisite, or "no changes recommended".